**If I send only the type for `multiagent` on a Managed Agent and skip everything else, what ends up turned on? I figured it would all be off until I opt in.**

Two of the three members start on. Take this configuration in a Claude Managed Agents (beta) CreateAgent request:

```json
{ "multiagent": { "type": "multiagent_20261001" } }
```

With nothing else given, `workflows` is enabled and `subagents` is enabled. Only `advisor` defaults to disabled. To turn off workflows or subagents, set that member to `{"type": "disabled"}` yourself.

The advisor is the opt-in member, and enabling it takes one more field: an enabled `advisor` must include a `model`.